**Q: The invoice numbers in Airwallex look nothing like the ones in my books. How does invoice-chase work out which Airwallex invoice is which ledger invoice?**

Airwallex assigns its own `number`, in the form `INV-XXXX-0002`, and that value matches nothing in the ledger. The invoice-chase skill in Anthropic's Small Business plugin uses other keys. When the Airwallex invoice was created with the ledger invoice number in `metadata`, the skill matches on that number. Otherwise it matches on customer plus amount plus due date, and it gets the customer's name and email by calling `retrieve_billing_customer` on the invoice's `billing_customer_id`.